**Low effort hurt my results too much. Is there a middle option on Claude Opus 5.5?**

*We dropped our agent to `low` and it got fast but noticeably worse. Going back to plain `medium` is slower than we'd like.*

Try staying at `medium` and showing the agent elapsed time: add a sentence to the task saying time matters, and add a clock such as `[elapsed 252s]` before each request. Anthropic compared that setup with `low` effort for a single Claude Opus 5.5 agent on the Claude API. It scored 9.2 points higher on the DRACO deep research benchmark, 2.5 higher on Humanity's Last Exam (HLE), and 11.0 higher on an internal physics set. The typical task took 1.2 to 3.2 times as long as at `low`. That makes the clock the gentler tradeoff of the two.